A poetry-feedback app behaves oddly after two code paths were merged. Both now add a request-wide reuse setting, while older code still tags the final piece of each message. In quick-edit mode nothing changed, yet slow-review mode fails on every call.

The Claude API decides this case by comparing TTLs, the lifetimes of prompt cache entries. When the last block has its own explicit `cache_control` marker and the top-level `cache_control` field is also set, matching TTLs make automatic caching a no-op. Differing TTLs return a 400 error. Quick-edit mode leaves both at the 5-minute default, whereas slow-review mode sends a mismatch:

```json
{
  "cache_control": {"type": "ephemeral", "ttl": "1h"},
  "messages": [
    {"role": "user", "content": [
      {"type": "text", "text": "<poem draft>", "cache_control": {"type": "ephemeral"}}
    ]}
  ]
}
```

Removing the marker from the last block clears the error and lets the automatic breakpoint take effect. Giving both the same TTL also clears it.